Digging through dashboards and building manual reports are two chores that security teams using Mend.io can skip when they want information from the platform. They can instead put their questions to Claude, which queries the Mend.io platform data directly. This route is provided by Mend AppSec MCP, an application security (AppSec) listing in the Claude marketplace.